A project key in the Canopy project management app must be 2 to 10 uppercase letters matching `/^[A-Z]+$/`, the name must run from 1 to 100 characters, and any colour has to match `/^#[0-9A-Fa-f]{6}$/`. Those input rules make up part of `CreateProjectSchema`. A full project also has a UUID, an issue counter starting at 0, an archived flag starting at false and an empty settings record, which come from `ProjectSchema`. Both Zod schemas are given in the Canopy build plan in Anthropic's archived `riv2025-long-horizon-coding-agent-demo` repository.

```typescript
export const ProjectSchema = CreateProjectSchema.extend({
  id: z.string().uuid(),
  issueCounter: z.number().int().default(0),
  isArchived: z.boolean().default(false),
  settings: z.record(z.unknown()).default({}),
}).merge(TimestampFields);
```